Ingrid administers a job server whose process supervisor shuts down tasks that overrun. Her logs show Claude Code jobs ending with code 143 and no answer recorded for the last request.

That is how a `claude -p` run, Claude Code's non-interactive mode, responds to SIGTERM, whether the signal comes from `kill` or from a supervisor. Claude Code exits with code 143, leaves the turn that was in progress unfinished, and records no result for it.

If Ingrid wants the turn ended rather than abandoned, she should send SIGINT before stopping the process. A program that drives Claude Code through the Agent SDK can call `interrupt()` for the same purpose. In both cases the order matters: end the turn first, then stop the process.